**I want Claude spans going to a dedicated provider, not the app-wide one. Do I have to re-register globally to get that?**

There's no need to change the registration. By default the Anthropic SDK sends spans to the tracer provider your application registered, meaning the OpenTelemetry object that creates spans and passes them to an exporter. The `tracer_provider` option picks a different one. In Python it is a top-level key of the `open_telemetry` dict, while content settings sit one level down under `traces`:

```python
client = Anthropic(
    open_telemetry={"tracer_provider": provider, "traces": {"content_mode": "content"}}
)
```

This client sends its spans to `provider` and records prompts and responses in them. The option has no environment variable. Passing `open_telemetry` also overrides all `ANTHROPIC_OPEN_TELEMETRY*` variables, so list every non-default setting you want in the dict.